Owen's unit tests for a support-ticket classifier hit the real Claude API, and to avoid that he has started writing a fake HTTP server of his own. Anthropic's Rust SDK, the `anthropic` crate (public beta), already ships helpers for testing code that calls the API. They sit behind the `test-util` Cargo feature, which is off by default:

```sh
cargo add anthropic --features test-util
```

The feature adds three things: the `transport::mock` module, `Message::mock` and `beta().webhooks().sign`. The mock module and `Message::mock` are where Owen should look for his classifier tests, and `beta().webhooks().sign` is relevant to a teammate who tests webhook code. Without `test-util`, none of the three is part of the build.